**The head of research: updated, not replaced**

The head of research is the agent that participants create in Act 1 of the research-desk workshop in Anthropic's cwc-workshops repository, where it starts as nothing but a system prompt. In Act 2 it is updated, not replaced. Agents in Claude Managed Agents are versioned, so the head receives its full prompt and the dispatch tool (`dispatch_analysts`) as a new version of the same agent. Participants can open it in the Claude Console and look at that new version.